**Loading a long session history a page at a time**

An agent product that has collected many past conversations doesn't need to display them all when its session picker opens. The usual approach is to show one page immediately and fetch the next as the user scrolls down. For apps built on the Python Claude Agent SDK, version 0.1.51 or newer, this is done by passing `limit` and `offset` to `list_sessions()`.

```python
from claude_agent_sdk import list_sessions

project_dir = "/path/to/project"
page_1 = list_sessions(directory=project_dir, limit=20, offset=0)
page_2 = list_sessions(directory=project_dir, limit=20, offset=20)
```